Working with email templates in a Brevo account from a Claude conversation involves four tools. Two carry get in their names, `templates_get_smtp_templates` in the plural and `templates_get_smtp_template` in the singular. One carries create, `templates_create_smtp_template`, and the last is `templates_send_test_template`. They are listed together at the end of the tool list for the Brevo plugin in the Claude marketplace.